**Q: Languages in Claude voice mode?**

As of Anthropic's July 23, 2026 update, the languages available in voice mode in the Claude apps included English, French, German, Hindi, Indonesian, Italian, Japanese, Korean, Portuguese (Brazilian), Spanish (Latin America) and Spanish (Spain). These languages were offered on every plan, including the Free plan. Users could also switch language in the middle of a conversation. Claude does not detect your language automatically in voice mode, so moving away from English requires asking out loud or choosing from the language picker in voice settings.